**Hi! I just made a repo read-only in a Claude Tag Bundle and I'm staring at the Activity Feed event. Should it be in `repos_added`?**

No, `repos_added` and `repos_removed` cover write access. Read-only changes have their own fields in each `github_access_changes` item of the `ccr_agent_proxy_profile_updated` event. A repository that became read-only has its GitHub ID in `read_only_repo_ids_added`. One that stopped being read-only has its ID in `read_only_repo_ids_removed`. When a long list of read-only changes was cut, `read_only_repo_ids_truncated` is `true`.

Each item describes one GitHub organization whose access changed, so find the item for your repository's organization first. The Claude Tag API is a beta feature for Claude Enterprise organizations only.